On her first morning at an architecture studio, Hana opened a direct message with Claude in Slack, read its greeting and tapped a button beside #site-visits. By afternoon, colleagues were asking why Claude had appeared in that channel.

Hana had used the welcome message in Claude Tag, the product that brings Claude into Slack. The welcome message is the introduction Claude posts when a member first opens a direct message with it. It suggests a few public channels, each with an **Add to channel** button, and selecting the button makes Claude join that channel.

Claude performs the join with its own `channels:join` permission, so Slack's audit log attributes it to the Claude app and doesn't show Hana's selection. Nothing is misconfigured. If the team doesn't want Claude in #site-visits, `/remove @Claude` takes it out.